The Compliance API turns on and begins recording activity when you accept the terms for Enterprise Frontier Safeguards (EFS), in beta on Claude Models on Google Cloud (Anthropic managed). This covers your organization and any other eligible organization linked to your Verification Portal profile, and an organization linked after you accept can get it too. Acceptance has a second effect: an Organization Admin becomes able to turn off Anthropic Human Review.